`ANTHROPIC_AUTH_TOKEN`, `ANTHROPIC_API_KEY`, and `ANTHROPIC_BASE_URL` don't stay in your shell when you run Docker Compose for self-hosted Claude Managed Agents. Compose passes their values to the server, and the server uses them for model calls. During an upgrade, clear all three in the terminal where you run Compose commands:

```bash
unset ANTHROPIC_BASE_URL ANTHROPIC_API_KEY ANTHROPIC_AUTH_TOKEN
```